While preparing a charity fun run, volunteer coordinator Hannah notices that part of the form buyers see when paying is out of date. The run sells its entries through Ticket Tailor, and she would like to know which tools in Claude's plugin for it deal with that form.

The Ticket Tailor plugin for Claude works with checkout forms through four listed tools:

- `checkout_forms_get`
- `checkout_form_elements_get`
- `checkout_form_element_by_id_get`
- `checkout_form_element_update`

The names distinguish checkout forms from checkout form elements. `checkout_forms_get` is named for retrieving forms, while `checkout_form_elements_get` and `checkout_form_element_by_id_get` are named for retrieving elements, the second by ID. The tool whose name matches Hannah's correction is `checkout_form_element_update`. She can see all four on the Ticket Tailor page of the Claude marketplace, at claude.com/marketplace/plugins/ticket-tailor.